# Code review: porting response handling to `AsyncAnthropic`

A pull request moves a service from the synchronous client of the Anthropic Python SDK to the async one. The draft contains this function:

```python
from anthropic import AsyncAnthropic

client = AsyncAnthropic()


async def dump_body() -> None:
    with client.messages.with_streaming_response.create(
        max_tokens=1024,
        messages=[{"role": "user", "content": "Hello, Claude"}],
        model="claude-opus-5-6",
    ) as response:
        for line in response.iter_lines():
            print(line)
```

**Comment 1.** Keeping a context manager is correct. `.with_streaming_response`, which lets you stream the HTTP response body yourself, requires one so that the response gets closed reliably. On the async client, though, it has to be `async with`.

**Comment 2.** The loop needs `async for`. That applies to all three piecewise readers: `.iter_bytes()`, `.iter_text()`, and `.iter_lines()`. The other methods, such as `.read()`, `.text()`, `.json()`, and `.parse()`, are awaited instead.

The corrected version:

```python
async def dump_body() -> None:
    async with client.messages.with_streaming_response.create(
        max_tokens=1024,
        messages=[{"role": "user", "content": "Hello, Claude"}],
        model="claude-opus-5-6",
    ) as response:
        async for line in response.iter_lines():
            print(line)
```

**Comment 3.** Apply the same care to any call made through `.with_raw_response`, the property that exposes the raw HTTP response. The sync client returns an `APIResponse`, with the `httpx2.Response` stored in `.http_response`. The async client returns an `AsyncAPIResponse`, where `.parse()`, `.read()`, `.text()`, and `.json()` each need `await`. A line such as `message = response.parse()` therefore changes to `message = await response.parse()`.